`replay-user-messages` is the key that turns on replays of user turns in the TypeScript Agent SDK. Pass it through the `extraArgs` option with the value `null`, and the stream includes `SDKUserMessageReplay` messages, which are user messages marked `isReplay: true`. The replays cover messages that your app sends without `isSynthetic: true`, along with turns whose `origin` kind is `peer` or `channel`.

```typescript
import { query } from "@anthropic-ai/claude-agent-sdk";

for await (const message of query({
  prompt: "Hello",
  options: { extraArgs: { "replay-user-messages": null } },
})) {
  console.log(message);
}
```